The re-run-failures pattern is a two-pass way of using the Claude API's effort setting (`output_config.effort`, on models that expose it). Every task first runs at a low level, and only the tasks that fail run again at a higher one. It depends on a usable failure signal such as tests, a checker or a validator. In Anthropic's coding runs, it held or slightly beat the pass rate of using the higher level for everything, at a little over half the cost, with the failed cheap attempts included in that total.